Preparing a briefing for his school district's technology committee, a librarian is asked a simple question: if staff start using Claude, how many add-ons are there to pick from, and where are they found? He wants a number he can put on a slide.

The place to look is Claude Marketplace. In announcing that it was available, Anthropic said users can choose from more than 2,000 connectors and plugins there. The figure counts connectors and plugins together, and it is a floor, "more than 2,000", so his slide should use that wording instead of an exact total. Connectors and plugins form one of the three categories in Claude Marketplace; the other two are Claude-powered agents and products, and service partners, which the 2,000 figure does not describe.